**What Claude needs to know before writing `json.loads` on a tool result**

To parse a result in Python, Claude's code has to know what shape is coming:

```python
file_info = json.loads(await get_file_info({"path": path}))
```

A line like this depends on the tool returning machine-readable data such as JSON, and on a description that spells out the structure and the type of each field. Trimming the response to what is actually needed lowers processing overhead. These are the tool design recommendations for programmatic tool calling, the Claude API feature that runs on code execution tool version `code_execution_20260120` or newer.